A surf-forecast app keeps an endless loop alive in a container. It sleeps six hours, starts an agent that writes beach condition reports, and sleeps again. When the container restarts, the timing drifts.

Recurring agent work like this is what scheduled deployments in Claude Managed Agents (beta) are for. A scheduled deployment runs an agent on a recurring cron schedule, and each firing creates a session, so the app no longer needs its own timer to start one.

The developer creates the deployment with `POST /v1/deployments` (CreateDeployment), sending the `anthropic-beta: managed-agents-2026-04-01` header. In the Python and TypeScript SDKs the method is `client.beta.deployments.create`, which adds that header automatically. The deployment gets an ID beginning with `depl_`. Every trigger attempt also writes a `deployment_run` record, which carries either the created `session_id` or an `error.type`.